**Worked example: reading a Claude Tag Bundle credential object**

The Get Bundle Credential endpoint of the Claude API's beta Claude Tag organization API answers a successful request with HTTP 200 and a `BetaClaudeTagBundleCredential` object. Here is an example body:

```json
{
  "id": "apc_01SvpyRQK3nN6eH9uhRA7n1q",
  "allowed_hosts": [
    "api.example.com"
  ],
  "auth": {
    "headers": [
      {
        "name": "Authorization"
      }
    ],
    "type": "bearer"
  },
  "bundle_id": "capp_011CZkZjLP1cWxj5EtMmdgbq",
  "created_at": "2026-12-09T18:00:00Z",
  "display_name": "Internal billing API",
  "last_used_at": null,
  "path_prefixes": [
    "/api/v1/"
  ],
  "read_only": false,
  "type": "bundle_credential",
  "updated_at": "2026-12-09T18:00:00Z"
}
```

The object stands for a secret that a Bundle keeps for an outside service. Claude Tag attaches that secret to the requests a session makes to the service, without handing it to the session.

Four fields label the record: `id`, `bundle_id`, `display_name` and `type`. The top-level `type` is `"bundle_credential"`, which is separate from the `type` nested inside `auth`.

That nested `type` is `"bearer"`. Beside it, `headers` holds one entry whose `name` is `"Authorization"`. The `auth` object stops there: it gives the kind of authentication and the header's name, and it contains no secret value.

Both `allowed_hosts` and `path_prefixes` are arrays of strings, even though each holds a single item here (`"api.example.com"` and `"/api/v1/"`). The `read_only` field is a boolean, `false` in this case.

Three fields concern time. `created_at` and `updated_at` are timestamps, both `"2026-12-09T18:00:00Z"` in this body. `last_used_at` is `null`, so code that parses the object has to accept a null in that field.